# Decision guide: which setting controls what the daily-brief agent may do

The daily-brief agent, a quickstart in anthropics/claude-quickstarts, runs unattended as a Claude Managed Agents scheduled deployment. Three entries in `agents/daily-brief/deployment.md` decide what it can change, whether it posts, and how much it can spend.

**If the agent should read your preferences without altering them,** keep the shipped entry for `./memory_store_preferences.yaml`. Its `access` is `read_only`, and its instructions read: "The reader's preferences. Re-read them every run. Never write here."

**If the agent should keep records between runs,** leave `./memory_store_state.yaml` at `access: read_write`. This memory store is the agent's own state, described in its instructions as "Bookmarks, ledger, notes, proposals, and run records." It is the one of the two stores that the agent may write to.

**If you want to see a brief without sending it to Slack,** switch the state store's `access` to `read_only`. That makes the run a dry run, in which the agent prints the brief and posts nothing. The preferences store needs no change, since it is already read-only.

**If you are checking or changing the spending cap,** look at the `budget` block:

```yaml
budget:
  type: limit
  max_list_cost:
    amount: "500" # a string, in cents: "500" is $5.00 per run
    currency: USD
```

Two details matter when editing `amount`. The value is a string, so it is quoted. The unit is cents, so the shipped "500" in USD limits each run to $5.00, not $500.